Verifying `CLAUDE_CODE_SESSION_ACCESS_TOKEN` from a Claude Code self-hosted environment can be done with a standard JWT library, since the checks map directly onto what such libraries offer. A Python service can load Anthropic's JSON Web Key Set (JWKS) through a built-in client:

```python
import jwt
from jwt import PyJWKClient

JWKS_URL = "https://api.anthropic.com/v1/code/.well-known/jwks.json"
jwks = PyJWKClient(JWKS_URL)
```

That library is `PyJWT`. A Node.js service that wants JWKS fetching, caching, and `kid` selection handled for it can use `jose`. Self-hosted environments are a public beta on Team and Enterprise plans.